**`medium` effort on Claude Fable 5.1**

`medium` effort on Claude Fable 5.1 gives results that roughly match Claude Fable 5 at lower cost. Effort is the setting that trades off intelligence, latency and cost, and its default on this model is `high`. Claude Fable 5.1's capability gains over Claude Fable 5 appear across effort levels and are largest at the higher settings. Where your evals show that quality holds, step down to `medium` or `low`.